**Q: Can I treat `total_cost_usd` from the TypeScript Agent SDK as the amount I'll be billed?**

No. `total_cost_usd` on `SDKResultMessage` is an estimate in US dollars and not a billing statement, so it shouldn't be presented as an invoice figure.

It is a cumulative number, and its scope matches `modelUsage`, the per-model totals on the same result message. The two fields cover the same model calls, which include the main loop, subagents and internal calls such as compaction, and they reset at the same points. Resuming matters too: if a call resumes an existing session, its `total_cost_usd` includes the totals restored from the earlier calls of that session, not only the new work.